An orchestra's digital team keeps a history page for its season-planning work in Claude Enterprise. The script behind it pages through every cloud session in the organization and discards those from other projects.

The Compliance API can do that narrowing. Its remote session list, which returns sessions that run in the cloud, accepts 1–10 `project_ids[]` values. Only projects in the new projects experience qualify; List projects marks them with `is_coordinated` set to `true`.

```bash
curl --fail-with-body -sS -G \
  "https://api.anthropic.com/v1/compliance/apps/sessions/remote" \
  -H "x-api-key: $ANTHROPIC_COMPLIANCE_ACCESS_KEY" \
  -H "anthropic-version: 2026-10-21" \
  --data-urlencode "organization_ids[]=91012d09-e48b-438e-a489-1bebfd8fa6f9" \
  --data-urlencode "project_ids[]=chan_01Hq7ZkXw3Tn5vB8mRc2LdPy"
```

Expect a 400 when the chosen projects hold more than 5,000 sessions between them, when `user_ids[]` is sent too, or when the request covers anything other than exactly one organization. The endpoint serves Claude Enterprise organizations only, and the Compliance Access Key needs the `read:compliance_user_data` scope.